**Q: I'm new to hooks in the Python Agent SDK. If I reuse the same function for different events, how does it know which one triggered it?**

Look at `hook_event_name` on the input. In `claude-agent-sdk`, `PreToolUseHookInput`, `PostToolUseHookInput`, `PostToolUseFailureHookInput`, `UserPromptSubmitHookInput` and `StopHookInput` each extend `BaseHookInput`, the type that holds the fields common to all hooks. Each adds a `hook_event_name` field typed as a `Literal` with one fixed value: `"PreToolUse"`, `"PostToolUse"`, `"PostToolUseFailure"`, `"UserPromptSubmit"` or `"Stop"`, respectively.

Because the name identifies the input type, you can branch on it before touching event-specific fields:

```python
def summarize(hook_input):
    event = hook_input["hook_event_name"]
    if event == "PreToolUse":
        return hook_input["tool_name"]
    if event == "UserPromptSubmit":
        return hook_input["prompt"]
    return event
```